An event planner is organizing a three-day conference with Claude's help. Each new job, whether a speaker schedule, vendor comparison or attendee guide, begins with him pasting the same background notes, links and style rules from a text file he keeps for the purpose.

Projects in Claude Cowork replace that text file. Cowork is where Claude takes on complex, multi-step tasks on paid plans (Pro, Max, Ultra, Team and Enterprise), and a project groups related tasks into a persistent workspace with its own files, links, context, instructions and memory.

He organizes the conference tasks into one Cowork project, keeping the venue documents, links and instructions there. A wedding he is planning at the same time can get a separate project, with its own files, instructions and memory.